**Q: What format is the claude-for-legal "M&A Diligence — Standard" schema in? Fields per column?**

YAML. In the tabular-review skill of the corporate-legal plugin, the top-level key is `schema:`, holding a `name` and a list of `columns`. Every column has an `id`, a `label`, a `type` and a `prompt`, which is the question asked of each contract. Columns whose type is `classify` add an `options` list of allowed values. Here are two of the columns:

```yaml
schema:
  name: "M&A Diligence — Standard"
  columns:
    - id: term
      label: "Term"
      type: duration
      prompt: "What is the initial term?"

    - id: auto_renewal
      label: "Auto-Renewal"
      type: classify
      options: [none, annual, fixed_period, evergreen]
      prompt: "Does the agreement auto-renew? On what cycle?"
```

The `term` column has no `options` because it is a `duration` column, while `auto_renewal` has them because it is a `classify` column.